**I'm storing the per-member spend rows from the Claude Enterprise Admin API and can't find an `id` to key them on. Did I miss a field?**

You didn't. Those rows are SpendSummary objects, which are computed report rows rather than addressable resources, so they have no `id`. In this API (public beta, Enterprise plans with usage credits enabled), each row contains:

- `scope`: the member, always of type `"user"`
- `amount`: the effective limit in minor units, where `null` means unlimited and `"0"` means usage credits are disabled
- `currency` and `period`
- `source` and `spend_limit_id`: where the limit was resolved from
- `period_to_date_spend`: usage credits accrued since the current period began, also in minor units

The `user_id` inside `scope` tells you which member a row describes.